Once a person leaves a Claude Enterprise organization, their requests for a higher spend limit stop appearing in the Spend Limits API's listing, so a tally built from it covers current members only. The remaining requests arrive newest first. An admin can keep only certain statuses (`pending`, `approved`, `denied`) with `status[]`, or only certain requesters with `actor_ids[]`. The endpoint that behaves this way is `GET /v1/organizations/spend_limit_increase_requests`, which Claude Console organizations cannot use and which requires the `read:spend_limits` scope.